Anthropic support handles some switches from **Internal use** (only your team uses Claude) to **Customer use** (people outside your business use your product or service), the two use answers in the Verification Portal. Examples include organizations whose company accepted the terms for Enterprise Frontier Safeguards, in beta on Claude Platform, and organizations with Cyber Verification Program access or any form of zero data retention.